**Questions about finishing a module with `modernize-transform`**

`modernize-transform` is the command in the code-modernization plugin for Claude Code that rewrites one legacy module in a target stack. Below, `$system` and `$module` are its arguments.

*How does Claude show the old and new code together?*
It picks one representative behavior and displays it with `diff -y --width=160 <(sed -n '<lines>p' <legacy file>) <target file>`. A range that bears credentials is never chosen.

*Why are credential-like literals masked in the transformation notes?*
The notes file, `TRANSFORMATION_NOTES.md`, lives under `modernized/` and gets committed.

*Do those notes count as independent proof?*
No. They are Claude's own evidence. The independent re-check is `/code-modernization:modernize-verify $system $module`, which re-runs the tests and the comparison of legacy and new outputs, tries new inputs, and gives one verdict.

*What does Claude report when the command ends?*
Four things: tests passing, cases executed, lines of legacy retired, and the location of the artifacts. It then refreshes the report with `python3 "${CLAUDE_PLUGIN_ROOT}/scripts/build_report.py" $system`.

*What happens if that refresh does not work?*
The refresh is a convenience. Should it fail, or should `python3` be missing, Claude says so in one line and continues.

*What comes after the module is finished?*
Work moves to the next module in the modernization brief, the plan stored as `MODERNIZATION_BRIEF.md`. If the phase is done, the command to run is `/code-modernization:modernize-harden $system`.